An application that gives every user the same lengthy set of instructions can have the Claude API reuse them across requests. If the requests also define tools, those are rendered ahead of the system prompt and end up cached with it, with no second marker. The placement that achieves this is a prompt caching breakpoint, written as `cache_control`, on the final text block of `system`:

```json
"system": [
  {"type": "text", "text": "<large shared prompt>", "cache_control": {"type": "ephemeral"}}
]
```